A **Beta** badge on a Claude Enterprise MCP tunnel's page changes where a credential leak response begins. So does a **Beta token**, or the absence of a **Connect tokens** section. In any of those three cases, start with the response for a research preview tunnel. That check comes first. The second check concerns scope: if both token kinds or anything else could be exposed, such as stored keys, a host or an Owner's account, review when to respond to a compromise.